A systems administrator, Kwame, keeps his personal setup files in one folder and runs an installer there under restrictions, with the whole folder writable. The installer fails when it tries to append to his shell settings, and he wants to know exactly which files are off limits.

Anthropic Sandbox Runtime (srt) always blocks writes to nine files, whatever `allowWrite` permits. Five are shell config files: `.bashrc`, `.bash_profile`, `.zshrc`, `.zprofile` and `.profile`. Two are git config files: `.gitconfig` and `.gitmodules`. The remaining two are `.ripgreprc` and `.mcp.json`.

They belong to srt's mandatory deny paths, which guard against sandbox escapes and configuration tampering and apply automatically, with no `denyWrite` entry. A write to one of them fails like this:

```bash
$ srt 'echo "malicious" >> .bashrc'
/bin/bash: .bashrc: Operation not permitted
```